**`send_message` in the Claude Cookbook latency multi-agent recipe**

`send_message` is a client-side coordination tool in the Python Claude Cookbook recipe "Multi-agent teams under latency pressure and budgets". An agent calls it to message one or more other agents on its team. Both parameters are required: `recipient_ids`, an array of strings with at least one entry, and `content`, a string. Each recipient finds the message appended to its next tool result. The recipe's `tool` helper takes a name, description, properties and required list:

```python
SEND_MESSAGE = tool(
    "send_message",
    "Send a message to one or more other agents on your team. It is appended to their next "
    "tool result.",
    {
        "recipient_ids": {"type": "array", "items": {"type": "string"}, "minItems": 1},
        "content": {"type": "string"},
    },
    ["recipient_ids", "content"],
)
```